**`McpServer` and `buildServer()`**

`McpServer` is the class in the TypeScript MCP SDK (2.0.0 or higher) that creates a Model Context Protocol server instance. The example weather server constructs it with a `name` and a `version` inside a function called `buildServer()`, whose return type is `McpServer`. The same function registers the `get_alerts` and `get_forecast` tools on the new instance.

```typescript
import { McpServer } from "@modelcontextprotocol/server";

function buildServer(): McpServer {
  const server = new McpServer({
    name: "weather",
    version: "1.0.0",
  });
  // server.registerTool(...) for both tools follows
}
```